# Design Note: Storing a Product Manual Library with the Claude Files API

**Context.** A support tool written in TypeScript answers customer questions from a set of product manuals. The same manuals appear in request after request, so sending them again on every call is wasteful.

**Decision.** Each manual is uploaded once to the Claude Files API, which stores files for use in Messages API requests. The tool records the ID returned for each manual and places it as `file_id` in a content block whenever a question needs that manual. No re-upload is needed between calls.

**Constraints checked.**

| Question | Answer |
|---|---|
| How large can one manual be? | Up to 500 MB per file |
| How much can the library hold? | 1 TB in total per organization |
| How long does an upload stay? | Until it is deleted, or until its optional expiry arrives |
| Which platforms lack the feature? | Amazon Bedrock and Google Vertex AI |

**Consequences.** The manuals get no expiry, so they remain stored until the tool deletes them. Because the 1 TB limit applies to the organization and not to this tool alone, superseded editions are removed when a new edition ships:

```typescript
await client.files.delete("file_011CNha8iCJcU1wXNR6q4V8w");
```

That housekeeping costs nothing, since uploading, listing and deleting files are free operations. The budget line to watch is input tokens: whenever a message uses a manual's content, that content is billed as input tokens. Referring to a file by ID saves the repeated upload, not the token charge.

**Rejected deployment.** A proposal to run this design through Amazon Bedrock or Google Vertex AI was dropped, because the Files API is not available on either platform.